After a trial swap from Claude Fable 5.1 to Claude Fable 5.2, a developer of a city-planning digest sees a smaller bill but suspects the reports cover less. She wonders whether her test is broken.

Anthropic measured both lower cost and lower scores on DeepResearch Bench II, a rubric-graded research benchmark, in November 2026, with Claude Fable 5.2 run before its release. On the 44 fully graded tasks, Claude Fable 5.2 trailed Claude Fable 5.1 at each effort level, the setting that trades cost for intelligence:

- `low`: 5.8 points lower, 61% less per task
- `medium`: 7.0 points lower, 54% less
- `high`: 4.7 points lower, 20% less

None of the three 95% intervals included zero. On Claude Platform the recommended step is to test an upgrade on your own tasks before switching, so she should score both versions on past digests and weigh the gap against the saving.